**Code review: a Python Messages API loop ahead of migration to Claude Managed Agents**

This simplified agent loop is to be moved to Claude Managed Agents (beta). In it, `task` is the user's request, `tools` holds the tool definitions and `execute_tool` is the team's own function.

```python
messages = [{"role": "user", "content": task}]
while True:
    response = client.messages.create(
        model="claude-opus-5-6",
        max_tokens=1024,
        messages=messages,
        tools=tools,
    )
    messages.append({"role": "assistant", "content": response.content})
    if response.stop_reason == "end_turn":
        break
    for block in response.content:
        if block.type == "tool_use":
            result = execute_tool(block.name, block.input)
            messages.append(
                {
                    "role": "user",
                    "content": [
                        {
                            "type": "tool_result",
                            "tool_use_id": block.id,
                            "content": result,
                        }
                    ],
                }
            )
```

**On `messages` and both `append` calls:** Delete them. A Managed Agents session stores the conversation on the server, and the client exchanges events with it rather than passing an array back each turn.

**On `model=`:** The field stays the same but moves to the agent definition, as does a system prompt if one is added.

**On the `end_turn` test:** Replace it with a check for the `session.status_idle` event, which the session emits when the agent has no further work.

**On the `for block` dispatch:** Sort the tools behind `execute_tool` into two groups. Work covered by built-in tools runs automatically in the session sandbox and needs no `tool_result` message from us. Tools unique to this application remain as custom tools, declared with JSON Schema. The client still executes those, but the trigger becomes an incoming `agent.custom_tool_use` event, not a block found inside a request loop.